Ambiguous is a plugin listed in the Claude marketplace, and its page offers an "Add to Claude" link for adding it to Claude. The listing's tagline calls Ambiguous "The workspace built for human-AI collaboration." It goes on to describe 17 productivity apps reimagined so that work flows between a team and its agents. The page is at claude.com/marketplace/plugins/ambiguous and also names the tools that the plugin provides.